# Decision guide: built-in browser or Claude in Chrome for a Team or Enterprise organization

An organization on a Claude Team or Enterprise plan decides how Claude browses the web for its users. It can enable the built-in browser, which is part of the Claude desktop app, the Claude in Chrome extension, or both. Three questions separate the two.

**Where should Claude do the work?** The built-in browser opens in the side panel of the desktop app. Claude in Chrome acts on the page that a user already has open in Chrome. A team that wants help on the tab in front of them leans toward the extension, while a team that works inside Claude Desktop leans toward the side panel.

**Which accounts should Claude use?** Claude in Chrome uses the accounts that the user is already signed in to. The built-in browser is separate from the user's own browsers, so Claude doesn't see logins from them there unless the user chooses to import them. It works with accounts that the user signs in to inside it or imports.

**How much setup is acceptable?** The built-in browser has nothing to install, but the desktop app must be open and online. Claude in Chrome requires the extension to be deployed by the organization or installed by the user.

| Need | Fits |
| - | - |
| Act on a page already open in Chrome | Claude in Chrome |
| No extension to roll out | Built-in browser |
| Browsing kept apart from users' own browser logins | Built-in browser |
| Users with both kinds of need | Both |

Usage doesn't settle the choice in one direction: with either browser, web tasks consume more usage than regular chats.